# Troubleshooting: "a hook changed this call's input after auto mode reviewed it"

**Symptom.** Claude Code is running in auto mode, and a tool call is denied with this text:

```text
a hook changed this call's input after auto mode reviewed it
```

**Cause.** A `PreToolUse` hook, which runs before a tool call executes, returned `updatedInput` to rewrite the call's parameters but left out `permissionDecision`. Auto mode relies on a server-side classifier review, and when that review hasn't covered the rewritten input, Claude Code can deny the call. This wording appears in interactive terminal sessions and VS Code sessions that connect directly to the Anthropic API.

**What happens next.** Claude can send the changed call a second time so that the server reviews it. When Claude's next response repeats the changed input exactly, your hook fires again and keeps two powers: it can deny the call, or it can send it to the permission prompt. It can't rewrite the call again, because Claude Code drops any `updatedInput` from that run. The call that executes is the one the server reviewed.

**Do you need to fix the hook?** Usually not. Leave it unchanged unless Claude says in its reply that auto mode couldn't check the call.

**Why it shows up only sometimes.** In the sessions that display this text, a `command` hook defined in settings or in a plugin's hooks file can modify Bash, PowerShell, Monitor, Edit, Write, and NotebookEdit calls without triggering the denial. That allowance has limits. The denial can still appear in cases such as these:

- Any hook changed an earlier call in the same Claude response.
- A Bash command asks to run outside the sandbox.